"Looking is not choosing" is a rule in the supplier-quote-request skill of the Claude for Manufacturing plugin. Viewing an option, switching a quantity break on a page, or saying which option to discuss next sends nothing, places nothing and records no selection. The rule also covers revisions of the bid comparison: a revised comparison keeps the earlier one recoverable, and it never overwrites a recorded decision.